"Zoom Phone Has Not Been Enabled" (codes `2013`/`2031`) is a Zoom error that Phone endpoints can return even when the same token works for other APIs or users. The phone reference in the partner-built Zoom plugin for Claude lists three things to verify. `account_id` must be present in the Server-to-Server (S2S) token request, with the token coming from the expected account. Target users must actually have Zoom Phone entitlement. The caller or admin context must have permission for account-level Phone resources.